**Q: We already pay for a static analyzer and a dependency scanner, and every PR gets a human review. Now that we're adding the Claude Security plugin for Claude Code, I assume it takes over from those and we can retire them?**

That is not how the plugin's README positions it. According to the README, Claude Security reasons about code the way a human security researcher does, and this complements SAST (static application security testing), dependency scanning and code review rather than replacing them. On that description, your static analyzer, your dependency scanner and your pull request reviews stay in place, and Claude Security's researcher-style reasoning about the code is used alongside them.